The Informatica Data Exploration MCP server, a plugin in the Claude marketplace, is a wrapper around CLAIRE, Informatica's data-exploration agent, also described as the Claire discovery agent. Through the Model Context Protocol, the server exposes that agent's skills for two jobs: exploring the content of datasets and exploring mastered entities in IDMC.